Typing "what's the status of the latest pipeline" or "list recent commits on the main branch" into Claude Code is a way to query a GitLab project in plain language. Other suggested requests are "show me open merge requests in my project" and "create an issue for the authentication bug." Two steps come first: installation, and authentication with a GitLab account. These example prompts appear on the Claude plugin marketplace listing for the GitLab plugin.